**Slow interfaces, invalid coordinates and hard-to-trace failures**

An application that executes Claude's computer use actions faces three practical problems: the interface may not have updated yet, a requested action may be unsafe or invalid, and failures need troubleshooting afterward. A short wait such as `time.sleep(0.5)` after `click_at(x, y)` handles the first. Logging the type, params and result of every action handles the last. The middle one calls for action validation before execution, shown here in Python:

```python
display_width, display_height = 1024, 768


def validate_action(action_type, params):
    if action_type == "left_click" and "coordinate" in params:
        x, y = params["coordinate"]
        if not (0 <= x < display_width and 0 <= y < display_height):
            return False, "Coordinates out of bounds"
    return True, None
```